Correspondence is stored apart from the `matters/` folder in Anthropic's `litigation-legal` plugin (claude-for-legal repository). An outbound demand, made up of `intake.md`, `draft-v1.docx` and `checklist.md`, goes in `demand-letters/[slug]/`. Demands, subpoenas and regulator letters that come in are kept with their `triage.md`, and with `response-v1.docx` when a response is made, under `inbound/[slug]/`. Each week's status-request drafts to outside counsel, one email per matter alongside `_summary.md`, land in a dated folder, `oc-status/[YYYY-MM-DD]/`.